A learning technologist named Tobias Wren looks after his university's course platform, Canvas by Instructure. The university uses Claude for Education, Anthropic's offering for universities. So far Tobias has been pasting a plain web link to Claude into course pages by hand, and a chemistry professor has asked him whether there is a proper way to connect the two.

There is one: the Claude LTI, which can be set up in Canvas by Instructure for Claude for Education. It fits Tobias's case because Canvas is the platform his courses already run on. The instructions are in the Claude Help Center article titled "Set up the Claude LTI in Canvas by Instructure," which sits in the Claude for Education collection. Tobias can open that collection or search the Help Center for the title.